Separating the tenants of a multi-tenant SaaS product through IAM, the AWS access-control service, instead of through application code is one problem. Placing a judgment agent inside a continuous integration (CI) path, for instance a large language model acting as a reviewer, is another. These are the two cases that the Claude marketplace listing gives to illustrate what the AWS Startups Solution Architecture plugin covers.